# Four misreadings of the memory tool, corrected

Claude's memory tool lets the model create, read, update and delete files under `/memories` that last between sessions. Several mistaken assumptions come from losing track of which side, client or server, does what.

**"Anthropic stores the memory files."** Memory storage is client-side. Claude only requests operations; the application carries them out on storage that it controls, and the developer therefore controls data retention. On the data-handling side, the tool is eligible for HIPAA readiness and for zero data retention, though zero data retention comes with restrictions for Covered Models.

**"Stale files are someone else's concern."** Expiration belongs to the application. It should run a periodic cleanup that deletes memory files nobody has accessed in a long time. A research assistant, for example, might still hold notes from a topic abandoned long ago, and a scheduled job keyed to last access would remove them.

**"Only the newest models support it."** The tool is available on every model, from `claude-haiku-4-5-20251001` and `claude-opus-4-5-20251101` to `claude-opus-5-6`. It is stable on the Claude API, Amazon Bedrock, Amazon Bedrock (bedrock-runtime), Claude Platform on AWS, Claude Models on Google Cloud (both Anthropic managed and Google managed) and Microsoft Foundry.

**"Context editing and compaction are the same thing, and memory replaces them."** They differ from each other, and memory pairs with either one to manage long-running conversations.

| Feature | What it does | Where |
| --- | --- | --- |
| Context editing | Clears specific tool results | Client |
| Compaction | Automatically summarizes the whole conversation as it approaches the context window limit | Server |
| Memory tool | Keeps files that persist between sessions | Client-side storage |